Claude's monthly recap, which shows how a user works with Claude each month, omits some conversations. Anthropic names three kinds among those left out: incognito chats, conversations that used a health integration, and conversations that used the user's linked accounts in Personal Finance. The changelog introduces these with the word "including," so they are given as examples of excluded conversations and not necessarily as the full list.